A school-timetabling vendor creates one Claude workspace per school and has just signed its 1,200th customer. Its engineer planned to pick every school by hand in the list of workspaces whose traces go to the company's monitoring tool.

That list belongs to an OpenTelemetry destination, the configuration that tells the Claude API where to export spans. At most 1,000 workspaces can be selected for one destination, so picking 1,200 in **Selected** mode doesn't fit.

The **Workspaces** setting offers two other modes. **All** covers every workspace in the organization, including the Default Workspace and workspaces created later, with nothing to select. **All except** behaves like **All** but leaves out the workspaces that the engineer selects, which suits excluding a few test workspaces. Either can be chosen when adding the destination, or later by editing its **Workspaces** section in the Claude Console and clicking **Save**.